Prompting Claude Sonnet 5.5 is a guide that offers a prompt under the heading "Thoroughness at `xhigh` and `max` effort", meant to be added to your system prompt. Those two values are levels of the effort parameter, which governs how much thinking, tool calling and self-verification the model does. At either level, Claude Sonnet 5.5 can finish a task and then open rounds of review on its own initiative, which takes more time and tokens. Adding the prompt keeps that work on the task.